If a review by Claude's managed Code Review service doesn't finish on a GitHub pull request, check the summary of the **Claude Code Review** check run: an interrupted session gets one automatic retry, and the summary reports it. After a failure or a timeout, or after a push that left the earlier result in place, you can start the review again from that check run, provided the pull request comes from a branch in the same repository. The control to click is **Re-run**.